Two developers at a podcast studio are stuck on opposite problems with their Zoom capture services. Ben's receives nothing at all during recordings. Yuki's opens the same stream twice.

The fast decision tree in the RTMS 5-Minute Preflight Runbook covers both symptoms. The runbook is part of the partner-built Zoom plugin in anthropics/knowledge-work-plugins and deals with Zoom RTMS, which it calls backend-first media ingestion. No media at all points to a lifecycle event that was not received, or to a wrong webhook route. Duplicate streams point to a delayed webhook response or a missing active-session guard.

Ben should check whether a start event such as `meeting.rtms_started` ever reached his server and whether the webhook route is correct. Yuki should make her handler respond `200` immediately and add a guard that tracks one active connection per stream or session reference.